Three lines of JavaScript can stand in for the curl-and-jq step that saves GitHub's identity token for Anthropic's Workload Identity Federation:

```javascript
const fs = require('fs');
const token = await core.getIDToken('https://api.anthropic.com');
fs.writeFileSync('/tmp/gha-jwt', token);
```

The second line requests a token for the Claude API audience, and the third writes it to `/tmp/gha-jwt`. As with the shell approach, the job must hold the `id-token: write` permission. Put the code in the `script` input of a GitHub Actions step that uses `actions/github-script@v8`, the action that exposes `core.getIDToken(audience)`.